# Fill in the blanks: incremental text in C#

This drill uses the tool runner in the Claude C# SDK, a beta feature that executes tools whenever Claude calls them. Its streaming mode suits a program that should display output while a response is still arriving: every turn is processed incrementally, and every iteration hands over a stream of events.

**Blanks**

1. The runner is created by `client.Beta.Messages.______`.
2. The tool list is passed as the ______ argument.
3. The method that gives the nested async sequence is `runner.______()`.
4. An event is narrowed to a content block delta with `streamEvent.______(out var deltaEvent)`.
5. The delta is narrowed to text with `deltaEvent.Delta.______(out var textDelta)`.

**Completed program** (`calculateSumTool` is a tool defined elsewhere)

```csharp
var client = new AnthropicClient();

var runner = client.Beta.Messages.ToolRunner(
    new MessageCreateParams
    {
        Model = Model.ClaudeOpus5_6,
        MaxTokens = 1024,
        Messages = [new BetaUserMessageParam { Content = "What is 15 + 27?" }],
    },
    [calculateSumTool]
);

await foreach (var stream in runner.Streaming())
{
    await foreach (var streamEvent in stream)
    {
        if (
            streamEvent.TryPickContentBlockDelta(out var deltaEvent)
            && deltaEvent.Delta.TryPickText(out var textDelta)
        )
        {
            Console.Write(textDelta.Text);
        }
    }
    Console.WriteLine();
}
```

**Notes on the answers**

Blanks 1 and 2 are `ToolRunner` and *second*. The model, token limit and messages go into `MessageCreateParams`, and `[calculateSumTool]` follows it as a separate argument.

Blank 3 is `Streaming`. The sequence it returns holds one inner stream for each API call, which is why the program has two `await foreach` loops. `Console.WriteLine()` comes after the inner loop, so it runs once per API call.

Blanks 4 and 5 are `TryPickContentBlockDelta` and `TryPickText`. Joined with `&&`, they let through only the events that pass both tests, and `textDelta.Text` is the piece to write.